**Is the leaf hash just SHA-256 of the canonical JSON?**

Two bytes come before the JSON. The Access Transparency transparency log (beta, Claude Compliance API) hashes its Merkle tree as RFC 6962 defines:

```
entry         = version byte || UTF-8 bytes of the canonical JSON
leaf hash     = SHA-256(0x00 || entry)
interior node = SHA-256(0x01 || left || right)
```

For a version `0x02` leaf, the hash input is `0x00`, then `0x02`, then the JSON bytes. Be careful not to confuse the two uses of `0x01`. As an interior-node prefix it precedes the left and right child hashes. As a leaf version it is the first byte of an entry and follows the `0x00` prefix. Identical JSON under versions `0x01` and `0x02` produces different leaf hashes.